# Documenting warehouse tables in a generated data skill

Anthropic's anthropics/knowledge-work-plugins repository contains a data plugin, and one of its skills, data-context-extractor, writes company-specific data analysis skills from what analysts know. Part of that knowledge concerns tables. When the skill runs in Iteration Mode, which extends an existing skill, its third step is called Targeted Discovery. There Claude is told to look for the tables of the identified domain with the `~~data warehouse` schema tools, which belong to the tools that connect to the warehouse. It is also told to ask domain-specific questions and to write `references/[domain].md` from the domain template.

The skill's Reference File Standards say what table documentation should hold. Location gives the full table path. Description says what the table contains and when to use it. Primary Key explains how rows are uniquely identified, and Update Frequency records how often the data refreshes. Relationships shows how the table joins to others. Two further fields have a prescribed shape. Key Columns is itself laid out as a table, listing column name, type, description and notes:

| Column name | Type | Description | Notes |
|---|---|---|---|

Sample Queries, the last field, covers 2-3 common query patterns.

Those queries are checked again before delivery. The skill's Quality Checklist requires at least 2-3 sample queries per domain, and it requires that the SQL use correct dialect syntax. The skill's own exploration queries show how dialects differ on a similar task:

```sql
-- BigQuery: List tables in a dataset
SELECT table_name FROM `project.dataset.INFORMATION_SCHEMA.TABLES`

-- Snowflake: List tables
SHOW TABLES IN SCHEMA my_schema
```